**Porting an old fetch wrapper to `@anthropic-ai/sdk`. It has a `switch` on error message strings. Keep it?**

Drop it. The Claude TypeScript SDK throws typed exception classes, and a failure should be identified by its class, never by matching the text of its message. The classes are properties of the default `Anthropic` import, so no additional import is needed. Test them with `instanceof` in the `catch` block:

```typescript
import Anthropic from "@anthropic-ai/sdk";

const client = new Anthropic();

try {
  await client.messages.create({
    model: "claude-opus-5-6",
    max_tokens: 16000,
    messages: [{ role: "user", content: "Hello" }],
  });
} catch (error) {
  if (error instanceof Anthropic.AuthenticationError) {
    console.error("Invalid API key");
  } else if (error instanceof Anthropic.APIError) {
    console.error(error.message);
  }
}
```

Printing `error.message` in a log is fine; the branching is what belongs to `instanceof`. Place specific classes ahead of the base class `Anthropic.APIError`.